# Design note: slimmer responses for a research agent

**Context.** Our agent calls the Claude Messages API with `claude-opus-5-6` and the web search tool. Searches run through dynamic filtering, meaning they are issued from code execution and the code filters the results. The application shows only the final answer and never reads the raw search content, yet each response carries those blocks.

**Decision.** Use `web_search_20260318`, the earliest version that accepts `response_inclusion`, and change the value from its default of `"full"` to `"excluded"`.

```python
import anthropic

client = anthropic.Anthropic()

response = client.messages.create(
    model="claude-opus-5-6",
    max_tokens=4096,
    messages=[{"role": "user", "content": "Search for the current prices of AAPL and GOOGL, then calculate which has a better P/E ratio."}],
    tools=[{
        "type": "web_search_20260318",
        "name": "web_search",
        "response_inclusion": "excluded",
    }],
)
```

**Effect on the payload.** Where a code execution call finished in the same response and consumed a search result, the nested `server_tool_use` block and its paired result block vanish from the response completely.

**Effect on tokens.** There is none. In this flow Claude reads what the code outputs, not the blocks being dropped, so usage is the same under either value. We should not count this change as a token saving.

**Parser requirements.** Our response handling must still accept complete search results. The API returns them in full for any direct call to web search, and for any code execution call that paused before it completed. Those blocks are delivered so the client can include them in its next request, and our loop must preserve them for that purpose.